For a more stable prompt cache, Claude Code 2.1.267 made subagents and any session launched with `--system-prompt` or `--append-system-prompt` record their system prompt and tool definitions a single time rather than re-render them. Someone iterating on prompt text wants the opposite: a system prompt rendered anew for each request, not the one the conversation recorded. The same release supplies a flag for that case, `--system-prompt-snapshot off`.